**Can my WorktreeRemove hook just be `rm -rf` on the path? Claude Code already checks for unsaved changes, right?**

Don't rely on that. Claude Code uses git to look for changes. If your `WorktreeCreate` hook built the worktree outside a git checkout, say as an SVN working copy, uncommitted work there is invisible to Claude Code, and your `WorktreeRemove` hook is the place to catch it.

Make the hook do two checks before it deletes the directory. First, look for uncommitted work. Second, look for a disk mounted somewhere inside the directory, because `rm -rf` doesn't stop at the mount and deletes the files stored on that disk too.